**I run sales ops and want hard numbers. What results did sales and support teams get from Lindy's Claude-powered agents?**

Two figures in Anthropic's Lindy case study speak to this. For sales teams, Lindy AI agents running on Claude cut time-to-qualified-lead by 72%. More broadly, the agents delivered 3-5x productivity gains across customers' go-to-market and support workflows, which the case study ties to removing tedious tasks that used to consume valuable time. Lindy is an automation platform whose agents work alongside human teams, and the case study names Claude Sonnet 3.5 as the default model that Lindy implemented for them.